Where a request comes from can be the reason the Claude API refuses it. Developers may confirm that their key is valid and that `api.anthropic.com` is among the allowed hosts, yet still see failures when the code runs in a cloud sandbox with `limited` networking. This is the effect of the Claude API restrictions in limited sandboxes, part of the Claude Managed Agents beta (header `managed-agents-2026-04-01`). Only some calls are rejected, and moving those calls outside the sandbox keeps them working.